**Q: I found a handy bit of code someone else wrote, and it would fit nicely in the Anthropic Terraform provider. I assume I can just fold it into my own change and mention the author in a comment?**

That isn't the route the agreement gives. Section 7 (Third-Party Work) of the Anthropic Terraform project's Individual Contributor License Agreement v2.2 lets you submit work that is not your original creation to Anthropic, PBC, but separately from any Contribution, meaning your own original work. You must identify the complete details of where it came from and of any license or other restriction you are personally aware of, including but not limited to related patents, trademarks, and license agreements. You must also conspicuously mark the work as "Submitted on behalf of a third-party: [named here]".